A game studio's build-fixing agent uses Managed Agents but executes its tools on the studio's own machines. The engineer monitoring it finds no records of those tool runs among the traces coming from the API.

In a self-hosted sandbox, the sandbox runs the tools, so tool spans (trace records) come from the Anthropic SDK instead of the API. The environment worker in the Python, TypeScript, and Go SDKs traces each tool it runs with OpenTelemetry, along with each request it sends. It groups them under one `anthropic.environment.work` span per work item.

The engineer sets up SDK tracing in the process that runs the worker, registering a tracer provider before the first call. She also allows network traffic from the sandbox to the observability platform or OpenTelemetry Collector. SDK tracing for Managed Agents is available with all models on the Claude API, Claude Platform on AWS, and Claude Models on Google Cloud (Anthropic managed).